**Our first cluster got its CA through a setup token. I assumed a second cluster for our Claude Enterprise MCP tunnels could simply use that same CA. Wrong?**

Yes, that assumption is wrong: a setup token doesn't allow several clusters to share one certificate authority (CA). A shared CA calls for your own certificates. You create the CA, and an Owner or Primary Owner adds it in claude.ai. The tunnel stack then needs a connect token, but no setup token and no access to `api.anthropic.com`.

Your first cluster is already running on the setup token option, so bringing it onto the shared CA means changing its certificate option. That is done with a second install that replaces the first.